Fatima exported a machine name in `/etc/profile` on her team's data server. When she logs in and runs `claude`, the name appears in telemetry. When analysts connect through a Claude Desktop SSH session, it's missing. One analyst tried setting it on his own laptop, which also failed.

Both attempts put `OTEL_RESOURCE_ATTRIBUTES` where the SSH session never sees it. Only login shells read `/etc/profile` and similar files, and Desktop doesn't start Claude Code through a login shell. That explains why her own login-shell run works. As for the laptop, Desktop doesn't pass a value set on the computer that runs it to the SSH session.

The fix is to set the variable under `env` in the managed settings file on the remote machine, in the block that turns telemetry on, for example `"OTEL_RESOURCE_ATTRIBUTES": "host.name=build-7"`.